`--accept-command <sha256>` is a `claude plugin install` flag that approves one specific install command for a Claude Code plugin. The value is the `sha256` that a previous `--json` run reported in `shownCommand`. It works in place of `-y` and can't be combined with `-y`. The flag requires Claude Code v2.1.271 or later.

```bash
claude plugin install formatter@my-marketplace --json
claude plugin install formatter@my-marketplace --accept-command <sha256>
```